**Timeouts in the Anthropic Python SDK**

The Anthropic Python SDK (anthropic-sdk-python) added timeout controls at two levels. Version 0.3.10 (2023-08-16) allowed a default timeout to be set for clients. Version 0.6.0 (2023-11-08) supported passing an `httpx.Timeout`, the timeout object of the httpx HTTP library, to the timeout argument of a method, so an individual call could receive that object.